**Q: Claude Team plan, paying monthly. Where's the button to go yearly?**

Look in your Billing settings. As an Owner or Primary Owner of a Claude Team plan with a monthly subscription, you'll see a banner there that confirms your current monthly plan. Click the "Switch to Annual" button to begin changing to annual billing. Clicking it takes you to a confirmation screen that shows the total cost of the upgrade, and you finish by clicking "Confirm subscription." The /upgrade page offers a second route, with a button labeled "Switch to Annual plan."